**Default state of Allow sign-in from Claude Code in terminals and IDEs**

**Allow sign-in from Claude Code in terminals and IDEs**, a switch in the Enterprise Admin Console, is off by default. It has no effect on Claude Desktop. While it's off, Claude Code doesn't save a developer's attempt to sign in to the organization, and the developer sees this message:

```text
You chose an organization that is managed in Anthropic's Enterprise Admin Console
```